A developer at a veterinary clinic chain, Luis, copies appointment records out of MongoDB and pastes them into the prompt before each agent run. He would rather let the agent ask for records when it needs them, while his own code does the querying.

The host-side custom tool pattern in Claude Managed Agents, used through the Anthropic SDK's beta surface, does that in four steps:

1. His application defines a custom tool on the agent, with a name, description and input schema.
2. When the agent calls the tool, the session pauses with `requires_action`.
3. His own process runs the query, for example with `pymongo` in Python.
4. The process posts the answer back as a `user.custom_tool_result` event.

"Host-side" means the handler executes in Luis's application and not in the Anthropic-hosted sandbox, so the database credential stays with him.